**Email, Call and LinkedIn Compared in the Common Room Outreach Formats Guide**

Anthropic's knowledge-work-plugins GitHub repository hosts the partner-built Common Room plugin, whose compose-outreach skill sets guidelines for three channels: email, call scripts and LinkedIn messages. Each channel has a size limit, and each limit uses a different unit.

| Channel | Unit | Limit |
|---|---|---|
| Email | Sentences | 3-5 in total, no paragraphs |
| Call script | Seconds | Opening 10-15, Value Bridge 20-30, Ask 10 |
| LinkedIn message | Characters | 300 maximum |

The LinkedIn cap is deliberately lower than what the platform allows. According to the guide, the platform limit is 400 characters, and aiming for 300 prevents overruns.

Email and calls share the same sequence of named parts: an opening, a Value Bridge and an ask. In an email, the Value Bridge is 1-2 sentences that connect the prospect's signal (the specific activity the sender noticed) to something the sender can help with, and the guide's instruction is "Be concrete." It follows the opening and is followed by a single, specific, low-friction ask for a next step. All of these parts must fit inside the 3-5 sentence total.

On a call, the Value Bridge gets the largest share of time, at 20-30 seconds against 10-15 for the Opening and 10 for the Ask. The three-part script is meant to steer the conversation as a guide and is not to be read out word for word.

The LinkedIn format has no part called a Value Bridge. The term appears only in the email and call script formats.